The `instructions` parameter of the `compact_20260112` edit supplies a custom summarization prompt for threshold compaction, the beta Claude Messages API feature (header `compact-2026-01-12`) that summarizes older context at a token threshold. The C# and Go SDKs spell it `Instructions`. When provided, it replaces the default prompt completely and is not added to it. An example entry for `context_management.edits`:

```json
{
  "type": "compact_20260112",
  "instructions": "Focus on preserving code snippets, variable names, and technical decisions."
}
```